When nothing matches a user's question in any connected tool, the reply is meant to show what was tried and what to try next. Claude is told to repeat the query, name the sources it searched, and propose broader wording (the example swaps "PostgreSQL migration" for "database"), another time range, or verifying that the relevant source is actually connected. Anthropic sets out this no-results response in the search skill of its enterprise-search plugin, found in the GitHub repository anthropics/knowledge-work-plugins.